**I'm new to this. I added a managed MCP server and Claude Desktop says "Couldn't connect to {server} because it doesn't support automatic client registration". What did I miss?**

The entry's **OAuth** setting is **Auto-register**, which has Claude Desktop register itself as a client, but this server's identity provider (its OAuth service) requires a client that you register. `main.log` may report the same problem by noting that the authorization server does not support dynamic client registration. Register a public client at the identity provider with this redirect URI:

```text
http://127.0.0.1:53280/callback
```

Then change **OAuth** to **Bring your own client** and enter the new client's ID in **Client ID**.